# Design note: naming conventions for an MCP server that ships skills

Our server will publish Agent Skills following SEP-2640, the MCP Skills Extension (created 2026-04-23, status Final). The proposal is a record of the accepted design, and the current MCP specification takes precedence where the protocol has changed. This note fixes the names we control.

**Skill path segments.** The skill path is the run of segments that locates a skill directory, such as `acme/billing/refunds`. The requirements vary by position:

| Segment | Example | Rule |
| - | - | - |
| Final (the skill `name`) | `refunds` | MUST satisfy the Agent Skills naming rules |
| First | `acme` | SHOULD be a valid RFC 3986 `reg-name` |
| Other prefix segments | `billing` | SHOULD be valid URI path segments |

The extension places no further constraints on prefix segments, so their layout is our decision.

**Entry file and root.** Two addresses follow from the skill path and need no convention of ours:

```
skill://acme/billing/refunds/SKILL.md   (the required SKILL.md)
skill://acme/billing/refunds            (the root directory)
```

The root is the `SKILL.md` URI minus its `/SKILL.md` suffix. We must not emit it with a trailing slash.

**Scheme.** We use `skill://`, as servers SHOULD. A domain-native alternative such as `github://owner/repo/skills/refunds/SKILL.md` is allowed, and no scheme ranks above another. If we switched, the skill path would still end in the skill name, `SKILL.md` would still appear explicitly, and `skills/list` would still enumerate the skills.

**Extra frontmatter.** Frontmatter fields beyond those mapped to the resource's `name` and `description` MAY be exposed through the resource's `_meta` object. Any `_meta` key we add to a skill resource SHOULD carry the `io.modelcontextprotocol.skills/` reverse-domain prefix.